Classes and raw schema dicts travel through different arguments in the Anthropic Python SDK v1. A dict goes in `output_config={"format": {...}}`; the 0.x habit of giving it to `messages.stream()`, `messages.count_tokens()` or `beta.messages.stream()` as `output_format` ends in a `TypeError`. A type such as `Order` is the only value that those three methods, plus `messages.parse()`, `beta.messages.parse()` and `beta.messages.tool_runner()`, take as `output_format=`.

```python
# 0.x form, TypeError in v1
client.messages.count_tokens(..., output_format={"type": "json_schema", "schema": {...}})

# v1
client.messages.count_tokens(..., output_config={"format": {"type": "json_schema", "schema": {...}}})
client.messages.count_tokens(..., output_format=Order)  # unchanged
```